**Detecting the start and end of a screen share in a Zoom web app**

An app on the Zoom Video SDK for Web can learn about sharing activity from two events with different payload shapes. A payload of `{ action: 'Start' | 'Stop', userId }` signals a change in a peer's share state and belongs to `peer-share-state-change`. A payload of `{ state: 'Active' | 'Inactive', userId }` signals that someone began or ended a share and belongs to `active-share-change`. Handlers are attached with `client.on`, as the Zoom plugin's screen-share guide (anthropics/knowledge-work-plugins) does throughout.

```javascript
client.on('peer-share-state-change', (payload) => {
  const { action, userId } = payload;
});
```